**Someone on my team swears they tried to remove a document from a Claude project and it didn't go away. Would a failed delete show up anywhere?**

Look in the Compliance API activity feed, `GET /v1/compliance/activities`, for the activity type `claude_project_document_deletion_failed` (object name `ClaudeProjectDocumentDeletionFailed`). It records that a request to delete a document from a Claude project failed.

The field `claude_project_id` is required and holds the tagged ID of the project the deletion targeted. Two other fields are optional and nullable: `claude_project_document_id`, the targeted document's tagged ID such as "claude_proj_doc_01HX...", and `filename`, the document's name when it is known. Code that reads these records should handle either one being missing or null.

```
GET /v1/compliance/activities?activity_types[]=claude_project_document_deletion_failed
```